**Stopping members from making or uploading skills in Claude Desktop**

An admin in Claude for Government who does not want members to build or upload personal skills in Claude Desktop must switch a setting off, since its default is on. A single control covers both creation and upload. It appears under Config > Integrations with the label "Let members create skills", and release 2026.09.15.1 was the one that introduced it.